**Our agents start long-lived processes in the sandbox and return to them later. Anything to set before we leave self-hosted Claude Managed Agents 0.15.0 on Kubernetes?**

Set `sandbox.idleTimeout` yourself. In 0.15.0 and earlier its default was `30m`. On later releases, an idle sandbox ends after about 5 minutes unless you change the setting, and the processes inside it end too. A process that used to survive a 20-minute quiet stretch would therefore be gone.

To keep the earlier behavior, set `sandbox.idleTimeout` to `30m`. The change belongs in every sandbox values file (such as `cma-values.yaml`), so repeat it if you have more than one. This step is meant for Kubernetes deployments whose agents leave processes running.